**Q: I heard Anthropic added some new Claude certifications for partners. Which ones are new, and was there one already?**

Anthropic announced three new role-based certifications for members of the Claude Partner Network: Claude Certified Associate: Foundations, Claude Certified Developer: Foundations, and Claude Certified Architect: Professional. One certification did exist before them, Claude Certified Architect: Foundations, and the three new ones joined it.

The two Architect names are easy to confuse. Claude Certified Architect: Foundations is the earlier credential, while Claude Certified Architect: Professional is one of the additions. The Associate and Developer certifications are both new, and both carry the Foundations label.